# Change request: narrow an account-wide CMEK key policy

**Platform:** Claude Platform on AWS
**Resource:** the AWS KMS key used as our customer-managed encryption key (CMEK), attached to workspaces A and B

## Current state

The key's policy has no `StringEquals` entry. Both statements for the service principal `aws-external-anthropic.amazonaws.com` keep only `ArnLike`, so every workspace in our AWS account can use the key. This is the widest of the three scopes that the policy conditions allow.

## Option 1: listed workspaces for encryption and decryption

This is the middle scope and the one Anthropic's sample policy follows. Add this entry next to `ArnLike` in the statement that grants `kms:Encrypt`, `kms:Decrypt` and `kms:GenerateDataKey`:

```json
"StringEquals": {
  "kms:EncryptionContext:anthropic:compartment_uuid": ["<COMPARTMENT_UUID_A>", "<COMPARTMENT_UUID_B>"]
}
```

`kms:DescribeKey` is granted in a separate statement that has only `ArnLike`, so this option leaves that call at account scope.

## Option 2: listed workspaces for every call

This narrowest scope includes `kms:DescribeKey`. In both service principal statements, the `aws:SourceArn` value becomes a JSON array:

```json
"ArnLike": {
  "aws:SourceArn": [
    "arn:aws:aws-external-anthropic:<REGION>:<AWS_ACCOUNT_ID>:workspace/<WORKSPACE_ID_A>",
    "arn:aws:aws-external-anthropic:<REGION>:<AWS_ACCOUNT_ID>:workspace/<WORKSPACE_ID_B>"
  ]
}
```

`StringEquals` is optional under this option.

## Checks for the approver

- Each list names both A and B, since a list must contain all workspaces that the key is attached to today.
- The identifiers match their positions. Option 1 takes compartment IDs. Option 2 takes workspace IDs, recognizable by the `wrkspc_` prefix, and a compartment ID must not appear in an ARN.